**Q: Got a 409 archiving a Claude workspace. Code is `storage_attached_during_archive`. Did the archive still go through?**

Yes, the Workspace was archived. In the Claude Workspaces API, `storage_attached_during_archive` (HTTP status 409) reports a leftover problem: External Storage was attached to the Workspace while the archive was happening, and it is still attached.

To detach that storage, archive the Workspace a second time with the Archive Workspace endpoint:

```
POST /v1/organizations/workspaces/{workspace_id}/archive
```

The second call has a condition. It must be made by a caller that holds the `data-controls:external-storage:attach` permission, so check which identity you are calling as before you repeat the archive.